**Q: What does `kind: "task-notification"` on a message origin mean? TypeScript Agent SDK.**

A: In `SDKMessageOrigin`, it marks a synthetic turn injected for a delivery that arrives without a fresh user prompt, such as a finished background task. A prompt your application declares as a scheduled run carries this kind too. The shape is:

```typescript
{
  kind: "task-notification";
  subkind?: "scheduled-trigger" | "peer-send-message" | "external-event";
  fireReason?: string;
  runId?: string;
}
```

The optional `subkind` marks what raised the notification and requires Claude Code v2.1.213 or later; `peer-send-message` needs v2.1.224 and `external-event` needs v2.1.330. Background events such as a finished task have no `subkind`. `fireReason` and `runId` are optional as well.